**The "Trust bootstrap-delivered settings" menu**

**Trust bootstrap-delivered settings** is a menu in the in-app configuration window of Claude Desktop 20.10192.0 or later. It is how the window shows the `trustBootstrapDelivery` key, which overrides the default for whether users must approve certain values sent by the organization's bootstrap server. The menu offers three options: **Not set**, **Trust**, and **Ask each user**.